**New here. Can a script manage the service logins Claude uses from Slack and which sites it's allowed to reach, or is that admin-UI work?**

A script can manage both. The Claude Tag API, a beta open to Claude Enterprise organizations, has credential endpoints and domain endpoints. Credentials come in types and have their own limits. Domains have match fields and their own limits too.

Both relate to a Claude Tag Bundle, a named set of access to your tools that you attach to a Slack channel or workspace. The API changes a Bundle's service credentials and its allowed or blocked domains. Check the credential types, match fields, and limits before you build requests. Making changes requires an Enterprise Admin API key with the `write:claude_tag` scope in addition to `read:claude_tag`.